An aquarium maintenance startup's checker receives a proof for one Anthropic access event, takes the root hash packaged in the same response, finds that the two agree and marks the event good.

Agreement inside one untrusted response is not enough. With the Access Transparency transparency log (beta, Compliance API), the verifier rebuilds the leaf entries for a new Activity Feed event, hashes each, and fetches the inclusion proof. It walks the audit path from each leaf hash at the event's index up to the root hash of the checkpoint, the log's signed statement. The event verifies if one leaf hash reproduces that root. If none does, the served event is not the one the log committed.

The proof response can carry a different checkpoint from the one already held. That checkpoint must first pass the origin check, the signature check and a consistency proof linking it to the verifier's history.